Beta headers on Claude Platform give a request access to experimental features and new model capabilities before those become part of the standard API. Fallback credit is one such feature. It lowers the cost of retrying a refused Messages API request on another model, it is in beta on select models, and it requires a beta header. Send `fallback-credit-2026-07-01` on the first request and again on the retry.